Someone who has a list of teams or players and needs a printable tournament bracket can hand that list to Claude and receive the bracket in return. The plugin that offers this is called Tournament Bracket Maker, and it appears among the plugins in the Claude marketplace on claude.com. The names of the competitors are the input, and a bracket meant for printing is the output.